The current Claude tokenizer was introduced with Claude Opus 4.7. On this tokenizer, 1M tokens corresponds to roughly 555k words or 2.5M Unicode characters. Models that came before Claude Opus 4.7 fit about 750k words in 1M tokens, so the same token count holds fewer words on the current tokenizer. All of these conversions are approximate.